An identifier such as `T0123ABCD`, beginning with the letter `T`, is the one Slack itself assigns to a workspace. For a workspace managed through the Anthropic Terraform provider, the value can be read but not set in the configuration. It is found in `workspace_id`, nested in the read-only `slack` attribute of the `anthropic_beta_claude_tag_slack_workspace` resource.